Guidance that covers every connected Slack workspace and channel has to come from an Owner, the one role that can write at any scope. One level down, a workspace's text can also come from a Claude Tag admin. A single channel has the widest set of authors: Owners, Claude Tag admins, channel managers and channel members, with members excluded when they are restricted. These are the write permissions for custom instructions in Claude Tag.